**How a Claude Managed Agents session finds the right MCP credential**

Claude Managed Agents (beta, header `managed-agents-2026-04-01`) separates the description of a Model Context Protocol (MCP) server from the secret used to reach it. The agent definition lists each server by name and URL in `mcp_servers`. The secret arrives later, when a session starts, through the `vault_ids` parameter. A vault is a collection of credentials that you register one time and afterward refer to by its ID. SDKs spell the parameter differently: Java uses `vaultIds`, PHP `vaultIDs`, C# `VaultIds` and Go `VaultIDs`.

The platform pairs each credential with a declared server by URL. Credentials come in types such as `static_bearer` and `mcp_oauth`, and the one used for a server is the one whose `mcp_server_url` points at the same server as the `url` in `mcp_servers`.

The comparison is forgiving in three ways, because both URLs are normalized first. Scheme and host are lowercased, default ports are removed, and trailing slashes are stripped. Three other differences still break the pairing: another path, another subdomain, or a non-default port.

A missing match does not stop the connection. The platform tries the server unauthenticated. If that server demands authentication, the failure surfaces as `mcp_authentication_failed_error`. The same error type covers two further cases: the server refusing the credential from the attached vault, and a failed OAuth token refresh.

On Amazon Bedrock, AgentCore Gateways take the place of server URLs.